Moving Anthropic's orchestration mode example (Python SDK, Claude API, `claude-opus-5-6`) toward production means replacing its shell handling. For clarity it runs each bash call in a new subshell, and a `restart: true` input to `handle_bash_block` yields the text "Shell restarted." with no restart behind it. A production agent should keep one long-lived shell instead, which lets working directory, environment and `restart` act as documented. That persistent session is what the contract of the `bash_20250124` tool describes.